**A quick local database for trying the Claude apps gateway**

Running the Claude apps gateway on your own machine still calls for PostgreSQL, because the gateway stores device grants and rate-limit counters there. For local development, and for that purpose alone, a throwaway Docker container is enough:

```bash
docker run --rm -p 127.0.0.1:5432:5432 -e POSTGRES_HOST_AUTH_METHOD=trust postgres
```

Once the container is up, aim the gateway at it by setting `postgres_url` in the `store` block of `gateway.yaml`.